To lower the cost of a Claude workload running in Microsoft Foundry, a team can choose the right model, set effort, cache prompts, and trim instructions. Anthropic presents these four methods as applying to any Claude workload in Foundry. The list comes from the "What you'll learn" agenda of Anthropic's webinar scheduled for November 12, 2026, "Claude in Microsoft Foundry: control the cost, prove the value."